`tasks/update` is the JSON-RPC method through which an MCP client supplies input to an asynchronous task in SEP-2663, the Tasks Extension proposal created 2026-04-27. Its `params` are `taskId`, a string, and `inputResponses`, shaped per Multi Round-Trip Requests (SEP-2322). Every key in `inputResponses` MUST correspond to a currently outstanding key in the server's `inputRequests`.

```typescript
interface UpdateTaskRequest extends JSONRPCRequest {
  method: "tasks/update";
  params: {
    taskId: string;
    inputResponses: InputResponses;
  };
}
```

This Final proposal is a historical record, and the current Model Context Protocol specification is authoritative.